**Admin API coverage that reached Java on 2026-09-30**

Administrators working in Java gained access on 2026-09-30 to usage and cost reports per user, Claude Enterprise analytics, spend limits, groups and roles for role-based access control, and Plugins and Plugin Marketplaces, including removal of a plugin's org-wide installation setting. These Admin API additions, along with general availability of the Organization API endpoints, shipped in Anthropic Java SDK 2.67.0. The endpoint for listing spend limits shipped separately on that date, in 2.68.0.